**Q: What's the worst case if an agent's sandbox script refreshes a vault credential by removing the old one and saving a new one?**

You end up with neither. In a Claude Managed Agents (beta) `limited` sandbox, the call that archives or deletes a vault or a vault credential can succeed while the follow-up call that saves the replacement fails. Once the first call has gone through, the old vault credential can't be used again, whatever happens to the second call. This applies to archiving as much as to deleting.

So never replace a vault or vault credential that way from the sandbox. Calls that save vault credentials should be made from your own machine, your CI or your servers.